**Diagnosing a rejected resource on a self-hosted environment**

When a Claude Managed Agents (beta) session carries a resource that self-hosted sandboxes can't take, the API's response won't tell you which type caused it. You have to inspect the session's resources yourself: `file` and `github_repository` are rejected, and only `memory_store` is allowed. What you receive is a 400 error with general text: "Environment env_... is a self-hosted environment. `resources` are not supported with self-hosted environments."